**Q: I lead a project whose scope grows every week. I've always thought of Claude as a chatbot cut off from my team's actual data. Can it help me decide what to cut?**

It can, and it isn't necessarily cut off from that data. With Claude, Anthropic's AI assistant, you can pull in data from the tools your team uses. Having that information together lets you see what to prioritize, and from there you can narrow the project's scope.

The Claude 101 course on Claude Academy uses this same scenario, a work project with an ever-growing scope, as an example of collaborating with Claude. The course teaches how to work with Claude both directly and in the tools you already use.